**Q: I've gone through the troubleshooting fixes for Claude Science and it's still broken. Who do I tell, and what do they need from me?**

Contact Claude support; the Help Center article at support.claude.com/en/articles/9015913 is the place to start. Put two things in your report about Claude Science (beta): what you asked Claude, and what Claude showed you in response. For example, if you asked Claude to install a package on your Mac and it failed, include your request along with the error that appeared, such as `Operation not permitted`.